An epidemiologist is pooling results from many studies and needs person-by-person records from a finished trial, not just the published averages.

The data sharing policy drafted by Anthropic's clinical-trial-protocol skill, in the anthropics/healthcare repository, calls these records individual participant data (IPD). It says deidentified IPD may be available to qualified researchers upon reasonable request. The timing is after publication of the primary manuscript, typically 6-12 months after publication, and the policy includes an embargo period whose length in months is to be filled in. The stated purposes are meta-analyses and secondary analyses.

Her pooled study is a meta-analysis, so it fits. To ask, she submits a request to the sponsor and specifies her research question, and a data use agreement is required. Because the policy says the data "may be available," access is not guaranteed.